**What the fraud-detection renderers write**

The renderers of the fraud-detection skill in Anthropic's anthropics/healthcare repository are three scripts: `render-packet.js`, `render-dashboard.js` and `render-xlsx.js`. All of them write into the run directory held in the environment variable `$FRAUD_OUT_DIR`. Their output is one `provider-packet-<npi>.html` file per provider, named by the provider's NPI identifier, plus the dashboard `index.html` and the spreadsheet `referrals.xlsx`.

```
$FRAUD_OUT_DIR/provider-packet-<npi>.html   (one per provider)
$FRAUD_OUT_DIR/index.html
$FRAUD_OUT_DIR/referrals.xlsx
```